**The remote GitHub connector entry in `managedMcpServers`**

The remote GitHub connector for Claude Desktop on third-party inference is configured as a standard remote entry in `managedMcpServers`, the list of MCP servers that admins manage:

```json
{
  "name": "GitHub",
  "url": "https://api.githubcopilot.com/mcp/",
  "transport": "http",
  "headersHelper": "/opt/org/bin/github-token"
}
```

The device connects to GitHub's endpoint, and the personal access token is sent only in request headers from that device. GitHub's github-mcp-server documentation is authoritative for the hosted server, so check the endpoint URL, supported authentication methods and needed token scopes there.